**CLAUDE.md size guideline and `/doctor`**

A CLAUDE.md file, the persistent context that Claude Code loads at session start, should stay under 200 lines. Reference material belongs in skills instead, which are markdown files of knowledge, workflows, or instructions that load on demand. For a CLAUDE.md that is checked in, this Claude Code command returns trim proposals:

```
/doctor
```